When a secret or personal data that has to be deleted turns up in a Claude conversation, it gets removed even though the edit costs earlier reasoning. The cleanup covers each message and each summary containing the text, plus `system` and `tools`. If the text is inside a compaction block, discard that block and begin from your own summary. Safety and privacy take priority over preserved thinking.